Yuki, a freelance translator, is doing a digital spring cleaning. She has removed her old chats on claude.ai and is about to cross Claude off her list when she remembers that she also uses Claude Duet. She wonders whether the chat cleanup covered that as well.

She should treat it as a separate job. Claude Duet has its own way to delete data, apart from deleting Claude conversations. The conversation steps for consumer products like Claude Free and Claude Pro (the "⋮" button and "Delete" on the web, and the matching controls in Claude for iOS and Claude for Android) deal with conversations, removing them from history immediately and from Anthropic's back-end systems within 30 days. For Claude Duet data, Yuki follows the Claude Help Center's guidance on deleting Claude Duet data.